**Changing or disabling automatic session archiving in VS Code**

Idle Claude Code sessions in the VS Code extension are archived after two weeks of inactivity by default. That wait can be shortened to seven days, two days or one day, and entering `0` stops the automatic archiving altogether. On extension v2.1.265 or newer, the number of days (`1`, `2`, `7` or `14`) goes in `claudeCode.archiveInactiveSessions`.